**I'm seeing `commands path escapes plugin directory: ./../shared.md` in Claude Code. Does that mean the whole plugin failed to load?**

No. Claude Code discards only the offending path and loads everything else in the plugin. The error means that one component path either leads outside the plugin's directory or couldn't be confirmed to be inside it.

When the path was declared in `plugin.json` or in the plugin's marketplace entry, the leading component name tells you which field to look at. Here it is `commands`; another message might say `hooks`. The output of `claude plugin` commands words the same error differently, with the component name at the end:

```text
Path escapes plugin directory: ./../shared.md (commands)
```